**Q: I keep seeing something called Socket in the Claude marketplace. What is it?**

Socket is a plugin whose listing, at claude.com/marketplace/plugins/socket, describes it as the "Socket MCP server for scanning dependencies." Dependencies are the outside packages that a software project relies on. MCP stands for Model Context Protocol, and the Socket server is built on that protocol. According to the listing, the server brings real-time dependency scanning directly into Claude, which means that packages are checked from within a conversation. The listing page has an "Add to Claude" button, and its tagline is "Secure your code by default."